Two developers at a trade association disagree about how to bring the association's monthly Zoom webinar into its member portal. One has read about the Zoom Video SDK and wants to use it. Members, however, expect to join with a meeting number and a password.

The Zoom plugin in Anthropic's anthropics/knowledge-work-plugins repository addresses this in its "Custom Meeting UI (Web)" guide. According to the guide, the Video SDK should not be used when the requirement is specifically a Zoom meeting. It is also the wrong choice when the user expects Meeting SDK auth, meeting numbers, passwords, webinar behavior, or ZAK/OBF rules, which the guide connects to meetings outside the app account.

The portal involves meeting numbers, passwords and webinar behavior, so the guide rules out the Video SDK here. It routes the work to Meeting SDK Component View, which shows the meeting inside the page.